**Field reference: values a Compliance API client had to reinterpret after September 2026**

Code that parses Compliance API responses was affected by three announcements. Each entry names the field, the change, and what a parser should do.

**`filename` and `title`** (Activity Feed; file, project document, and artifact activities). From September 24, 2026, these fields were always empty or left out. The change also covered activities recorded before that date, so reading an older time range does not bring the values back. Treat both fields as absent. To show a file name, project document name, or artifact title, take the ID from the activity and look it up using a Compliance Access Key that carries the `read:compliance_user_data` scope.

**`product_surface`** (local session endpoints, which cover sessions on users' machines). Values beginning with `office_agents` identify Claude for Microsoft 365 sessions in Excel, PowerPoint, Word, and Outlook. For those sessions, the local session endpoints came out of beta on September 24, 2026. Match on the prefix instead of testing for equality:

```python
def is_microsoft_365(product_surface):
    return product_surface.startswith("office_agents")
```

**`system_actor` and `user_actor`** (Activity Feed; memory activities). An actor identifies who or what performed an activity. Beginning September 28, 2026, memory activities from Anthropic's bulk migration off the legacy memory experience were recorded with a `system_actor` whose `service` is `memory-migration`. Before then, such activities carried a `user_actor` for the user who owns the memory. Existing records were not relabeled. A filter on `memory-migration` therefore misses migration activities recorded before the change, and those older rows still appear under the owner.